**Q: Looking up a federation issuer with Anthropic's Terraform provider. Which arguments do I pass?**

Only one. The `anthropic_federation_issuer` data source, which reads an external OIDC identity provider that your organization trusts, requires `federation_issuer_id`, a String holding the ID of the federation issuer.

```hcl
variable "federation_issuer_id" {
  type = string
}

data "anthropic_federation_issuer" "example" {
  federation_issuer_id = var.federation_issuer_id
}

output "issuer_url" {
  value = data.anthropic_federation_issuer.example.issuer_url
}
```

Every other attribute is read-only. That group includes `id`, `name`, `issuer_url`, `jwks` and `poll_status`, so you can reference them elsewhere in the configuration, as the output above does, but you cannot set them in the `data` block.